`claude attach <id>` began reporting the cause and exiting in Claude Code v2.1.247, on Linux and WSL, when a background session's terminal host process had died; before, it waited without reporting an error. The same release made such a session fail within seconds with the reason. In agent view (`claude agents`, research preview), an open that produced no output ended after about ten seconds with a restart offer, and `Enter` on the row restarted the session with its conversation. Earlier versions showed `opening… · esc to cancel` indefinitely.